**Traffic peaks and the slowest replies arrive together**

A chat product on the Claude API meets its response-time goal for most of the day, yet its worst waits coincide with peak load. One candidate cause is rate limiting: requests receive 429 errors, get retried, and finish late. Retries of that kind can end up as the slowest part of the distribution. The safeguards are rate-limit headroom, meaning usage kept below the limits, and a review of the SDK client's timeout and retry settings against the latency target.